While drafting a three-year budget for a community theater, the finance manager reaches the software line and hesitates. She has seen introductory discounts vanish after twelve months, and she is tempted to pencil in full price for Claude from year two onward.

Claude for nonprofits ties its discount to the organization's status. On the Team and Enterprise plans, the nonprofit discount remains active for as long as the organization maintains its nonprofit status. If the theater stays a nonprofit through all three years, the discount continues through them as well.

For the figures themselves, she checks the nonprofit solutions page, which shows current prices. The 30-day deadline that applies to newly approved applicants without a Claude account is a separate rule, and it doesn't affect a team already on nonprofit pricing.